An integration that calls a Claude model numbered 4.6 or lower through Amazon Bedrock should hold off on the API version upgrade for those calls. If it uses an Anthropic SDK, the installed version stays put. If it sends the version manually, the value stays unchanged. The way forward has a fixed order: change the model to Claude 4.7 or later, then change the API version. The cause is that Bedrock limits API version `2026-10-21` to Claude 4.7 and later models.